The `Origin` header is what an MCP App's infrastructure should allowlist on, in place of `Referer`, when asset or API requests fail only on iOS. WebKit does send `Origin`, while it omits `Referer` on cross-origin subresource requests. Requests from an MCP App running in Claude carry an `Origin` under `claudemcpcontent.com`. An allowlist pattern of `*.claudemcpcontent.com` also matches the MCP Apps of other connectors, so it suits only public files, or an API that requires a token added by the app to each request and returns `Cache-Control: no-store`. Don't return `Access-Control-Allow-Credentials` with it.